A developer of a garden-design app on Claude Models on Google Cloud (Anthropic managed) wants to compare the cost of keeping model processing in the US with the default behaviour. He opens the workspace's geography settings to flip a switch and finds that he can't edit them.

The control he needs is `inference_geo`, the data residency parameter, which is supported on this Anthropic-operated platform. Its default is `"global"`. US-only inference is chosen per request:

```json
"inference_geo": "us"
```

Setting `"us"` costs 1.1x the price. The workspace's geo settings are read-only on Claude Models on Google Cloud (Anthropic managed), which explains the locked screen. Every request that should run US-only has to carry the field, and a request that omits it gets `"global"`.